**Q: I've written curriculum for years, and I'm sizing up the Learning Commons plugin for Claude. My understanding is that the point is better lesson material, not just looking standards up. Have I got that right?**

Yes, that matches how Learning Commons is presented in its Claude marketplace listing. The listing says the plugin lets you "generate more precise, standards-aligned instructional content that supports coherent learning and reflects educational best practices and learning science." That wording is the listing's own claim about the benefit.

Lookup is part of the plugin too. The listing describes aligning with the academic standards of all 50 states, breaking those standards into granular learning components, and tracing learning progressions, all within a K-12 scope. The content it describes generating is instructional content aligned to such standards.